Noor's API access at her nonprofit covers a single model, yet her question is which model suits their grant-summary task best. When she deselects the others during the pre-launch access check, Anthropic's eval-audit-and-sweep skill (in anthropics/cwc-workshops) has Claude raise a warning. If fewer than two models survive that check, Claude is told to say so before launching the sweep, which is the run of an eval across models and parameter settings. The reason is what such a run can show: with one model, the result will only rank parameter settings within that model and will not answer "which model." Because the warning comes ahead of the launch, Noor learns that her original question will go unanswered before any run takes place.